A market-research startup profiles 3,000 companies each week, with Claude looking up pages and running calculations. The developer makes these calls one at a time, believing that discounted bulk processing handles only plain text prompts.

Claude's Message Batches API has no such restriction on server tools, the tools run within a server-side agentic loop. All of them work in batch requests: web search, web fetch, code execution, MCP connectors, advisor, and tool search. The batch worker runs the same server-side agentic loop as the synchronous Messages API.

Since the profiles are not needed immediately, the developer can submit each company's tool-enabled Messages request as one entry in a batch, with its own `custom_id`, then collect results when `processing_status` is `ended`. Batches cost 50 percent less. A result with `stop_reason: "pause_turn"` marks an incomplete turn that needs a follow-up request.